**How many examples should go in a few-shot prompt for Claude? I've only written two and I'm out of ideas.**

Aim for 3–5 examples for best results. Few-shot prompting (also called multishot prompting) means including samples in the prompt to steer format, tone, and structure, and that range is the recommendation for current Claude models, including Claude 4.6 and later models and Claude Haiku 4.5.

You don't have to write the rest alone. Give Claude your initial pair and ask it to generate additional examples based on them. You can also ask Claude to evaluate the set for relevance (how closely it mirrors your use case) and diversity (whether it varies and covers edge cases):

```text
Evaluate these examples for relevance to my use case and for diversity. Then generate two more based on this set.
```